**Q: If I put my Claude Agent SDK agent on Modal, that takes care of all the hosting work, doesn't it?**

Only half of the jobs. A Claude Agent SDK deployment has four: spawn a container when work arrives, route requests to the container that owns the session (the conversation), manage lifecycle by killing idle containers and restarting crashed ones, and persist session transcripts. The Claude Cookbook's hosting guide for a Python agent (May 22, 2026) divides them by tier. With Docker (tier 1), you do all four by hand. Modal (tier 2) takes over spawn and lifecycle. Kubernetes plus a small gateway (tier 3) takes over all four. The agent container never changes from one tier to the next.